Every Monday, a recurring Claude job at a chain of fitness clubs drafts class-attendance recaps while the managers' laptops are closed. The developer behind the company's reporting portal wants those conversations to show up next to the ones people start by hand.

For a Claude Enterprise organization, the Compliance API's remote session list is the place to look. It returns cloud runs of Cowork scheduled tasks, and that includes tasks that users create in the unified Claude experience. Call it with a Compliance Access Key that has the `read:compliance_user_data` scope; an Admin API key (`sk-ant-admin01-...`) gets 403 Forbidden.

One gap matters for the portal. The list does not return most runs of Claude Code cloud scheduled tasks, so a recurring job of that kind will be mostly or wholly absent from the results.